Two requests reach the Claude API during a busy period. One is handled on a best-effort basis, ranked together with everything else that arrives. The other is put ahead of all other requests, which helps keep "server overloaded" errors to a minimum even at peak. The first request is on the Standard tier, which is the default. The second was assigned to Priority Tier, something possible only because its organization holds an existing capacity commitment. Such commitments can no longer be bought, and service tiers are marked legacy.